# Creating a deployment in Claude Managed Agents (beta)

In the Claude API's beta Managed Agents, a deployment describes how the sessions created from it are set up: which agent runs, in which environment, and what each session receives first. You create one with `POST /v1/deployments`. Three headers are accepted and all are optional: `anthropic-version`, `anthropic-beta` and `anthropic-workspace-id`.

Four body parameters are required.

**`agent`** identifies the agent to deploy. Passing the agent's ID as a string pins its latest version. Passing an `agent` object lets you give both the id and the version. In either form the agent has to exist, and an archived agent cannot be deployed.

**`environment_id`** is the ID of an `environment`, which defines the container configuration for the deployment's sessions. The value is 1 to 128 characters long.

**`initial_events`** lists the events that each session receives immediately after it is created. The array holds between 1 and 50 events, and each one has the type `user.message`, `user.define_outcome` or `system.message`.

**`name`** is a label for people to read, from 1 to 256 characters.

Optional parameters include `async_tools` and `budget`. A minimal JSON body, with placeholder IDs, uses only the required four:

```json
{
  "agent": "AGENT_ID",
  "environment_id": "ENVIRONMENT_ID",
  "name": "Changelog drafter",
  "initial_events": [
    {
      "type": "user.message",
      "content": [{"type": "text", "text": "Draft the changelog."}]
    }
  ]
}
```

Every session created from this deployment uses the named environment's container configuration and starts by receiving the drafting request.